**How to Check a Proposal Draft, Following the grant-rfp-writer Skill**

These steps draw on the gotchas file of grant-rfp-writer, a skill in Anthropic's small-business plugin for writing grant applications and RFP responses.

1. **Have the compliance matrix in place first.** The skill tells Claude to build this matrix before any prose, with every requirement mapped to a section and assigned a status. Evaluators are usually required to reject a submission that lacks a required form rather than allowed to overlook it, and the missing form scores zero however strong the narrative.

2. **Re-read each requirement after drafting, phrase by phrase.** The file names the near-miss answer as the most common scoring failure: a well-written section that addresses something adjacent to the requirement. Given "Describe your approach to maintaining service in occupied facilities," three pages on general maintenance methodology miss the point. The answer has to cover noise, hours, access, disruption and safety around building users.

3. **Read every reused paragraph against the current requirement and recipient.** Reuse is encouraged, even aggressively, but copied text reliably keeps the wrong agency name, keeps an outdated number, or answers a requirement other than the one now asked. In the file's made-up case, Okonkwo Mechanical addresses the Department of Veterans Affairs in a submission to the Army Corps of Engineers.

4. **Flag unsourced figures instead of inventing them.** Where a number or outcome has no source, the skill's example has Claude insert a placeholder marked `[NEEDS DIRECTOR]` that asks for the exact figure and where it came from. Once the answer arrives, the sentence is written with that figure and a citation, such as "(internal pre/post assessment, 2024 program year)".